**Do I have to put SSH keys in my runner image so Claude Code sessions can clone and push?**

Not if you use the Anthropic git proxy, also called Anthropic-managed git. In Claude Code self-hosted environments (public beta on Team and Enterprise plans), a runner is the process you deploy to run cloud sessions inside your network. With the git proxy on, the runner asks Anthropic to serve git for its sessions, so the image needs no SSH keys, credential helper, `.netrc`, or other git credentials for the session itself.

For a user's session that Anthropic serves, the runner's clone and the session's own fetches and pushes go through Anthropic, which uses the GitHub OAuth token stored for the session's creator. All of the session's repositories must be on github.com.